Not every task needs every detail that an Agent Skill contains. A request to extract text from a PDF has no use for a form-filling guide, so the guide can live in its own file and be opened only when a form comes up. What Claude needs first is an overview that says where each detailed resource is, much as an onboarding guide's table of contents does. `SKILL.md` plays that part, and the arrangement is known as progressive disclosure.